# Briefing: Fact-Check, Render and Other Tools in CNA TAIWAN NEWS

**Subject.** 中央社新聞 CNA TAIWAN NEWS is a Claude marketplace connector that links Claude to the database of Taiwan's CNA (中央社). This briefing covers the tools that fall outside its news, photo and video groups, along with the third-party material that the connector uses.

**Third-party material.** The connector's listing says that its data extends beyond CNA's own content to publicly available third-party information. Government bulletins and fact-checking reports are the two examples that the listing names.

**Fact-check tools.** Fact-checking also appears in the tool list, where three names share the prefix `fact-check-`:

- `fact-check-guide`
- `fact-check-publish`
- `fact-check-review`

**Render tools.** Four tools begin with `render-`, and each name ends with a different format:

- `render-brief`
- `render-knowledge-graph`
- `render-newspaper`
- `render-timeline`

**Tools outside the named groups.** Three further entries belong to none of the larger families. They are `cna-translation-lookup`, `cna-word-map` and `o-info-search`. The first two carry the `cna-` prefix that the news, photo and video tools also use, while `o-info-search` is the only tool in the list whose name starts with `o-`.

**Overall size.** The connector lists 18 tools in all. The ten named in this briefing, made up of three fact-check tools, four render tools and three ungrouped tools, account for more than half of that total. The other eight are news tools and photo and video search tools.

**Condition of use.** The listing states that an active account is required.